**Which values can a tool_result status take?**

*Our job queue uses states like "pending", "done" and "error". I've been copying them straight into the `status` field of `tool_result` blocks for async tools in the Claude Messages API. Is the field free-form?*

It isn't. The `status` field takes exactly three values: `"running"`, `"completed"` and `"failed"`. Anything else comes back as a 400 `invalid_request_error` with the message `Input should be 'running', 'completed' or 'failed'`, and the API returns it before calling Claude.

Translate your queue's states before you build the block. Work that is still going gets `"running"`, and a result that failed gets `"failed"`, with text in `content` that says what failed. Leave `is_error` off any block that has `status`.